Claude Haiku 4.5 lists two separate cutoffs, five months apart. Its reliable knowledge cutoff is Feb 2025, which marks the date through which the model's knowledge is most extensive and reliable. Its training data cutoff is Jul 2025. In a comparison with the current lineup, the knowledge cutoff shown for each model is the reliable one, so Feb 2025 is the figure that stands beside Jun 2026 for Claude Haiku 5.5.